**Code review: patient names in a strict tool schema (Python SDK, Claude Opus 5.6)**

Protected health information (PHI) must not be included in tool schema definitions when you use strict tool use, even though the feature is HIPAA eligible. Strict tool use is the `strict: true` setting that makes Claude's tool inputs follow a JSON Schema. This tool definition, meant for a `claude-opus-5-6` request, breaks the rule:

```python
tool = {
    "name": "book_appointment",
    "strict": True,
    "input_schema": {
        "type": "object",
        "properties": {
            "patient": {"type": "string", "enum": patient_names},
            "date": {"type": "string", "format": "date"},
        },
        "required": ["patient", "date"],
        "additionalProperties": False,
    },
}
```

**Problem.** The list `patient_names` ends up inside `enum`, which is part of the schema. The Claude API caches compiled schemas apart from message content, and the cached copies do not get the PHI protections that prompts and responses get.

**Requested change.** Remove the `enum` and keep a plain string:

```python
"patient": {"type": "string"},
```

The patient's name can then be supplied in the prompt and come back in Claude's response. Message content is the only place PHI should appear, and there it is protected under HIPAA safeguards.

**Other places to check.** Switching from `enum` to another keyword does not fix anything. Four schema locations must be free of PHI: property names, `enum` values, `const` values and `pattern` regular expressions. A `const` that holds one patient's name fails review for the same reason. So does a property named after a patient, or a regular expression built from patient data. The generic property name `patient` is fine, since it identifies nobody.